# Lab: Sign a Fake Inference Hooks Request Yourself

Building the sender's side once makes the verifier easier to understand. Inference hooks, a Claude Enterprise feature, has Anthropic call your AI security server, an HTTPS service that answers each request with allow or deny. Those calls are signed under the Standard Webhooks specification. `webhook-id` names the delivery, `webhook-timestamp` gives the signing time, and `webhook-signature` holds the signatures.

This Python script produces all three headers from a made-up secret:

```python
import base64, hashlib, hmac, time

secret = "whsec_" + base64.b64encode(b"lab-only-key").decode()
body = b'{"request_id": "lab-1"}'
message_id, timestamp = "lab-1", str(int(time.time()))

key = base64.b64decode(secret.removeprefix("whsec_"), validate=True)
payload = f"{message_id}.{timestamp}.".encode() + body
expected = b"v1," + base64.b64encode(
    hmac.new(key, payload, hashlib.sha256).digest()
)
headers = {
    "webhook-id": message_id,
    "webhook-timestamp": timestamp,
    "webhook-signature": "v1,AAAA " + expected.decode(),
}

print(any(
    hmac.compare_digest(expected, candidate.encode())
    for candidate in headers["webhook-signature"].split()
))
```

**Exercise 1.** The script prints `True` although the first value is junk. The header may hold several space-separated `v1,<base64>` values in standard base64, and one constant-time match is sufficient. Both sides of the comparison are bytes, because `compare_digest` raises when a `str` contains non-ASCII characters.

**Exercise 2.** Remove the space after the colon in `body` and compute the HMAC-SHA256 again. The JSON means the same thing, yet the digest changes. For that reason a server hashes the body as it arrived, before parsing or re-encoding it.

**Exercise 3.** Shorten the secret to `whsec_` alone. The key is now empty, and anyone could forge a signature against it, so a real verifier rejects the request. It also rejects when the secret can't be decoded.

Keep the decoder standard. A URL-safe decoder derives wrong key bytes whenever the secret contains `+` or `/`, and most secrets do.